**`amount` and `period_to_date_spend` are strings**

`amount` and `period_to_date_spend` are the monetary fields directly under `spend_summary` in the example response of the Claude API's Get Spend Limit Increase Request endpoint. The example writes both as quoted JSON strings and not as JSON numbers, and it sets `currency` to `"USD"`. This excerpt of `spend_summary` shows the three fields:

```json
{
  "amount": "50000",
  "currency": "USD",
  "period_to_date_spend": "12050.5"
}
```